Writing a Claude API download to a path, and overwriting any file already there, combines the Anthropic Java SDK with standard `java.nio.file` classes. The SDK's `download` call returns an `HttpResponse` (package `com.anthropic.core.http`), its type for binary responses. Declare the response in a try-with-resources statement so that it is closed afterward. Inside the block, the response's `body()`, the target path and `StandardCopyOption.REPLACE_EXISTING` are the three arguments to `Files.copy`.

```java
String path = "saved-file.pdf";

try (HttpResponse response = client.files().download("file_abc123")) {
    Files.copy(response.body(), Paths.get(path), StandardCopyOption.REPLACE_EXISTING);
} catch (Exception e) {
    throw new RuntimeException(e);
}
```